In a property-management tool, Claude summarizes tenants' maintenance requests. The prompt is one block of text holding the rules, building background, and the tenant's message, and Claude sometimes treats the background as part of the complaint. The developer has been separating the parts with rows of dashes.

XML tags fit this problem. They help current Claude models, including Claude 4.6 and later models and Claude Haiku 4.5, parse complex prompts unambiguously, especially when a prompt mixes instructions, context, examples, and variable inputs. Wrapping each type of content in its own tag reduces misinterpretation.

```xml
<instructions>
Summarize the maintenance request in one sentence.
</instructions>
<context>
The building has 40 units and a shared laundry room.
</context>
<input>
{{TENANT_MESSAGE}}
</input>
```

Here `<instructions>` holds the task, `<context>` holds the background, and `<input>` holds the text that changes on every request.